A grocery delivery company has a nightly job that makes sure each store's Slack channel gives Claude the inventory tools. To avoid granting the same thing twice, the developer planned a lookup before every request.

The tools are a Claude Tag Bundle, a named set of access, and each attachment is a Bundle target. In the Claude Tag API (beta, Claude Enterprise organizations only), attaching a Bundle again to the same channel or workspace returns the existing Bundle target. The job can repeat this Python call each night without checking first:

```python
client = anthropic.Anthropic()

target = client.beta.organization.claude_tag.bundles.targets.create(
    "capp_011CZkZjLP1cWxj5EtMmdgbq",
    target={
        "type": "slack_channel",
        "slack_channel_id": "slch_011CZkZmRt4vNq8sHbYw2KdX",
    },
)

print(target.id)
```

If the Bundle is already attached to that channel, the printed `btgt_` ID belongs to the attachment that was there before.